**What is AgentMail in the Claude marketplace? I saw it while browsing and couldn't tell what it actually does.**

AgentMail is a connector in the Claude marketplace with the tagline "Email inboxes for AI agents," and that describes its job: it gives AI agents email inboxes of their own. Once it is connected, an agent, or you working in Claude, can create a dedicated inbox on the fly. From that inbox the agent can send, receive, reply to and forward email. It gets the full context of each thread and can work with drafts and attachments. All of this happens through tool calls, meaning the agent invokes the connector's tools to do each step.